# Self-test: predict what happens next in a Claude CMEK setup

Each item describes a moment in setting up a customer-managed encryption key (CMEK) for Claude with Azure Key Vault. Answer before reading on.

**1. You reuse a 3072-bit RSA key from your vault and add no tags. Will verification pass?**

It will fail. RSA at 3072 bits is a supported type, so the key qualifies, but it also needs the tag `anthropic-org-<ORGANIZATION_UUID>=true`, built from your Anthropic organization ID in lowercase.

**2. You tag that key. Is the Azure side complete?**

Two steps remain. Tagging stands in for creating a key and for nothing else. Anthropic's service principal must still be created, and the role assignment must still be made.

**3. The add-key dialog shows a Client ID field. What goes in it?**

Leave it empty on both Claude Platform and Claude Enterprise. The fields to complete are **Vault URI**, **Key name**, and **Tenant ID**, using values supplied by the person who created the key. Confirm the **Organization tag** before clicking **Add**.

**4. Your Claude Platform organization has legacy zero data retention (Legacy ZDR). You select a workspace on the Data retention page. What reveals the key selector?**

Choosing **Standard data retention** makes **Encryption key** appear. Following **Save**, the data retention terms are shown and you click **Accept**. Attaching the key can't be undone.

**5. On Claude Enterprise, 20 seconds have passed since you clicked Add, and there is no result. Has it failed?**

It may still be running, since the check can take up to 30 seconds. Success reads **Encryption key configured.** and failure reads **The encryption key couldn’t be added.**